**Q: I've run plenty of Intune deployments, so I figured I could set up Claude for Intune entirely from our Microsoft consoles. Does Anthropic have to do anything?**

Yes, one step belongs to Anthropic. Employees can't sign in to Claude for Intune, the managed Claude app for iOS and iPadOS on the Enterprise plan, until Anthropic has enabled Microsoft sign-in for your organization's email domains.

To request it, contact your Anthropic account team or support and list the email domains that your employees use to sign in. Because Claude for Intune accepts Microsoft sign-in only, employees have no alternative method to fall back on while this step is outstanding.